**I majored in history and have never really coded. Am I at a disadvantage with Claude Code, or is there an argument the other way?**

Vulcan Technologies CEO Tanner Jones, who has no traditional engineering background, has made the argument the other way. In Anthropic's November 2025 article on YC startups he said, "If you understand language and you understand critical thinking, you can use Claude Code well." He thinks people who studied humanities might have "some marginal benefit," because language is the medium for communicating with AI. He added that prompts may execute better for people with a great command of language who are good at well-organized ordinal lists, nested bullet points and well-thought-out processes. This is Jones's opinion, and he hedged it with "might" and "may."